Students in a night-school history course keep copying down captions that change a second later. Their instructor asks the school's developer to make unfinished lines look obviously temporary.

The React `LiveTranscription` example from the Zoom plugin (anthropics/knowledge-work-plugins), built on the Zoom Video SDK for Web, already styles them that way. Every row shows the speaker's display name in bold, then the text. The row gets a CSS class of `final` or `interim` depending on `isFinal`, where interim means the caption is still updating.

```typescript
<div className={`transcription-entry ${entry.isFinal ? 'final' : 'interim'}`}>
  <span className="speaker">{entry.displayName}:</span>
  <span className="text">{entry.text}</span>
</div>
```

Its `<style jsx>` block makes interim captions gray and italic so they stand apart from final ones:

```css
.transcription-entry.interim {
  color: #888;
  font-style: italic;
}
.speaker {
  font-weight: bold;
  margin-right: 5px;
}
```